Unlinking, in Linked billing (a beta feature of Claude Platform OAuth), is how a customer ends the connection that lets a developer's app bill the customer's Claude organization. Anthropic doesn't notify the developer when a customer does this. The developer is responsible for checking whether customers are still linked. This matters because the Claude API refuses requests billed to a customer whose connection has ended.